No audit event about Anthropic staff views is written for data handled by Anthropic-hosted stateful applications, the Files API or the Message Batches API. The cause is shared: zero data retention (ZDR) does not cover them. To check another API or feature, see whether the feature eligibility table in Anthropic's data retention guide marks it ZDR eligible, because that marking sets the API and feature scope of Access Transparency.